**When someone in our Claude Enterprise organization shares their own plugin with a coworker, I can't find any `claude_plugin_` event for it. Is sharing logged anywhere?**

Yes, under names that do not mention plugins. On the Compliance API Activity Feed, a share given in claude.ai appears as `role_assignment_granted`, and a share withdrawn there appears as `role_assignment_revoked`. A filter that keeps only events starting with `claude_plugin_` skips both.

To see who a member's plugin is shared with, use the Plugins API's read-only shares endpoint:

```
GET /v1/organizations/plugins/{plugin_id}/shares
```

The two feed events show shares being given and withdrawn, while the endpoint lists who has the share.